The manager of a research-assistant product sees that an investigation request from Anthropic has closed and cannot tell whether the team's answer arrived in time.

In Enterprise Frontier Safeguards (beta), the request is a Safety Case, and its JSON file in your Case bucket holds the answer. Your team has 7 calendar days from `created_at` to respond. `status.type` is `open` or `closed`, and only a closed file has `status.reason`. That field is `null` if Anthropic gave no reason. Otherwise it is an object whose `type` explains the closure:

| `status.reason.type` | Meaning |
| --- | --- |
| `responded` | Anthropic has your response. |
| `window_ended` | No valid response within 7 calendar days of `created_at`. |
| `ended_by_anthropic` | Anthropic ended the case before the 7 calendar days ended. |

Anthropic can add values, so reporting code needs a fallback for unfamiliar ones.